**Choosing which tunnel's token to rotate**

A token rotation request to the Claude Admin API names its MCP tunnel in the URL path. The Tunnel's ID goes in as a string between `tunnels/` and `/rotate_token`:

```
POST /v1/organizations/tunnels/{tunnel_id}/rotate_token
```

That slot is the `tunnel_id` path parameter, and the route has no other. Note that this beta route, Rotate Tunnel Token, is deprecated: `/v1/tunnels` on the Claude API supersedes it, and removal follows a migration window.